**I remember that points of the form (1, t, t², ...) give n vectors in ℝ^k with any k of them independent. Is that correct?**

Yes. The curve `(1, t, t², ..., t^{k-1})` is called the moment curve, and evaluating it at n distinct parameter values gives n vectors in ℝ^k of which any k are linearly independent. The reason is that the Vandermonde determinants formed from these vectors are nonzero. The parameter values have to be distinct for this to work. The math-olympiad skill, in the math-olympiad plugin of the GitHub repository anthropics/claude-plugins-official, lists the technique as "Moment curve for distinctness". It recommends it whenever n objects in ℝ^k are needed with "any k are independent" or a similar genericity condition.